After you move or rename a folder that is connected to a Claude cloud session, the question about keeping it connected waits for Claude to act. On sessions hosted on an organization's own servers, the trigger is a failure to list, read, or save files in that folder. Otherwise, the trigger is Claude's next shell command in a session using the folder. Either event brings up Claude Desktop's renamed-folder prompt on a Mac with macOS 14 or later.